Why does the upload spinner never stop? A student building a lecture-notes app picks an audio file in the browser, the request stays pending for a long time, and his backend finally returns a timeout. On another attempt the upstream reply is empty.

His backend uses fast mode, the synchronous transcription path of Zoom Scribe. The partner-built Zoom plugin in anthropics/knowledge-work-plugins describes exactly these symptoms in its Scribe troubleshooting guide, "Common Drift and Breaks", under a request-shape mismatch. According to the guide, the docs show JSON containing a `file` URL, but the official quickstart also proxies multipart upload and forwards a `FormData` request. Two request shapes are therefore in circulation.

The guide's preferred fix is to treat uploaded files and URL-based files as two separate request paths instead of forcing both through one JSON shape. The student separates his upload handling from his URL handling.